A research assistant prototypes in Jupyter and will later move his LlamaIndex code into a plain Python script. He has copied two odd lines about asyncio from an example and wants to know whether they matter in either place.

Those lines appear in the Claude Cookbook recipe for LlamaIndex's `SubQuestionQueryEngine`, published March 1, 2024, which makes async queries answered by Claude Opus 5.5:

```python
import nest_asyncio
nest_asyncio.apply()
```

They are necessary only in a Jupyter notebook. Jupyter runs an event loop behind the scenes, so starting another loop for async queries produces nested event loops. Nesting is normally not allowed, and `nest_asyncio` permits it for convenience. The assistant should keep the two lines in his notebook, ahead of his async queries, and he does not need them once the code leaves Jupyter.